# Four mistaken assumptions about speed and thinking controls in the Claude API

**"Fast mode has one speed effect and works everywhere."** Speed has two measures, output tokens per second and time to first token, and `https://platform.claude.com/docs/en/build-with-claude/fast-mode.md` explains what fast mode speeds up in those terms. Use is conditional too. The page lists supported models, which of them need a beta header, platform availability, access, rate limits and what fast mode can't be combined with. It also covers which tokens the pricing applies to, the interaction with caching and the fallback pattern.

**"Effort is fixed once a conversation starts."** There are two ways to change it mid-conversation. Both are described at `https://platform.claude.com/docs/en/build-with-claude/effort.md`, with the effort levels, their cost-quality tradeoffs and the interaction between effort and thinking.

**"Extended thinking and adaptive thinking are one topic."** Claude Platform documents them separately. For extended thinking's parameters and the requirements on `budget_tokens`, read `https://platform.claude.com/docs/en/build-with-claude/extended-thinking.md`. For adaptive thinking setup, effort levels and examples with Claude Opus 5.6, read `https://platform.claude.com/docs/en/build-with-claude/adaptive-thinking.md`.

**"A task budget is invisible to the model."** On supported models, the model sees the budget and paces its work to it. Task budgets come with a beta header. `https://platform.claude.com/docs/en/build-with-claude/task-budgets.md` gives the header, the supported models, what the budget counts and what happens when it runs out.